Era Context's transactions group holds five of the 24 tools that this personal finance plugin lists in the Claude marketplace:

```
transactions__list_recurring_charges
transactions__list_spending_categories
transactions__list_transactions
transactions__manage_automation_rules
transactions__manage_transaction_tags
```

After the prefix, three names begin with "list" and cover recurring charges, spending categories and transactions. Two begin with "manage" and cover automation rules and transaction tags.